**Balancing reasoning and speed, then checking the model**

To adjust reasoning or speed in a Claude application on a Google Cloud project, start by checking the Availability section of the feature's page, which says which models support it. The options without a beta label are fast mode, effort, four kinds of thinking (preserved, interleaved, extended and adaptive) and turning thinking off. Beta options add thinking titles, progress updates, per-message effort and task budgets. This set is what Claude Models on Google Cloud (Anthropic managed), the Anthropic-run Claude API, offers.